**"Above your cost limit" after the quick first pass**

"Above your cost limit" is the mark a Claude API latency sweep gives a configuration (model, effort and thinking together) whose measured cost exceeds the per-task limit by more than the noise. A configuration so marked gets no full pass. The others still in receive the full eval. Carried forward from it are the best configuration within the cost limit, the best at no more than today's cost where that is a different one, and every configuration tied with either.